`mcpToolTimeoutSec` is a setting for third-party (3P) deployments of Claude Desktop, added in v1.37937.0 on 2026-08-25. It sets how long a call to an MCP (Model Context Protocol) tool may run before it times out. The default given at release was 180 seconds, which is the limit that applies when no other value has been configured.